Marketing claims in a product launch get their own route inside Anthropic's claude-for-legal repository. If Claude is reviewing a launch for legal issues and finds that it carries a substantial marketing component, the instruction is to hand the claims section over to the `marketing-claims-review` skill. That instruction comes from the handoffs listed in `launch-review`, the skill in the product-legal plugin that produces a category-by-category launch review memo.